**The ARN of a Managed Agents session on Amazon Bedrock**

A Managed Agents session on Amazon Bedrock can have its own ARN (Amazon Resource Name), which identifies the session and should not be mistaken for an IAM role's ARN. It stays the same permanently. Some sessions are created without one, so code reading the value has to handle null. In responses from the beta List Sessions endpoint, `GET /anthropic/v1/sessions`, this ARN is found in each item's `resource_arn` field.